With AWS credentials in the environment (`AWS_ACCESS_KEY_ID`, `AWS_SECRET_ACCESS_KEY` and `AWS_SESSION_TOKEN`), along with `AWS_REGION` and `ANTHROPIC_AWS_WORKSPACE_ID`, a developer can list an organization's Workspaces without a bearer token. Curl signs the request with SigV4, AWS's request-signing scheme, and sends it to the regional `aws-external-anthropic` host. This is how the beta List Workspaces call is made on Claude Platform on AWS.

```bash
curl https://aws-external-anthropic.$AWS_REGION.api.aws/v1/organizations/workspaces \
    -H 'anthropic-version: 2026-10-21' \
    --aws-sigv4 "aws:amz:$AWS_REGION:aws-external-anthropic" \
    --user "$AWS_ACCESS_KEY_ID:$AWS_SECRET_ACCESS_KEY" \
    -H "x-amz-security-token: $AWS_SESSION_TOKEN" \
    -H "anthropic-workspace-id: $ANTHROPIC_AWS_WORKSPACE_ID"
```